One-level delegation is a validated rule of multiagent sessions in Claude Managed Agents (beta). The session's coordinator can hand work to the agents on its roster, which is the set of subagents it may call, and no other agent in the session delegates. An agent that has `multiagent` set in its own configuration therefore cannot be rostered. The create or update that tries it fails with a validation error. Both `multiagent` types are covered, and disabling the rostered agent's workflows does not make it eligible.